When Claude Opus 5.6 is ruled out as an advisor because its 30-day data retention requirement can't be met, the executor model that does the task can stay as it is. Claude Platform's advisor tool (beta) has a substitute that advises every executor Claude Opus 5.6 advises and that sits outside the Covered Models, the group subject to this retention rule. That substitute is Claude Opus 5.5, with the model ID `claude-opus-5-5`.